**What does IT need to roll out to employee machines before Compliance API local session capture starts?**

Nothing gets installed on the device. Anthropic records each local session (a conversation run on a user's machine in a product such as Cowork in Claude Desktop or Claude Code) on the server side, as the client's requests reach the Claude API. No data is gathered beyond the requests the client already sends. The conditions are on the account side: the session endpoints are available only to Claude Enterprise organizations, capture is tied to the Compliance API being enabled for the organization, and it applies while users are signed in with their Claude Enterprise account.